`facebook-organic` and `instagram` are skills in the Windsor.ai for Local Business plugin for Claude, and both deal with organic activity. The `facebook-organic` skill covers Facebook Page and post insights, namely views, reach, engagement, reactions, follows, and video and Reels plays, and it can reply to, hide or unhide comments. The `instagram` skill covers Instagram account and post insights and comments, and it publishes image, carousel, Reel and story posts.